# Questions and answers: limiting web fetch in the Messages API and Claude Managed Agents

**How do I restrict where Claude fetches from?**
Use `allowed_domains` to fetch only from named domains, or `blocked_domains` to rule domains out. A tool definition can't combine the two. In the Messages API they sit on the web fetch tool in `tools`:

```json
{
  "type": "web_fetch_20260318",
  "name": "web_fetch",
  "blocked_domains": ["private.example.com"],
  "max_content_tokens": 100000,
  "response_inclusion": "excluded"
}
```

**Where do those fields go in Claude Managed Agents?**
Web fetch is on by default in the agent toolset, and the domain fields belong on that toolset's `web_fetch` entry. The same entry takes `max_content_tokens`.

**What happens to a page longer than `max_content_tokens`?**
The tool cuts it off at roughly that limit, so less text enters the context. This is useful for holding down token usage on big documents. PDFs and other binary content aren't subject to it.

**Does `"response_inclusion": "excluded"` save tokens in the same way?**
No. It strips nested fetch call and result pairs from the API response once a completed code execution call in that response has consumed them. Claude works from the code's output rather than those blocks, so the token count doesn't move. The parameter requires `web_fetch_20260318` or later.

**I set `"excluded"` in a Messages API request and still see full fetch results. Is that a bug?**
It is expected in two cases. Results of direct calls are always returned whole, as are results from code execution calls that paused before finishing. You receive them so that you can pass them back in your next request.